**Before I write a parser, what top-level keys should I expect when I retrieve a Managed Agents agent on Amazon Bedrock?**

The example 200 response of the Get Agent (Amazon Bedrock) endpoint, part of the Claude API beta and called as `GET /anthropic/v1/agents/{agent_id}`, contains 18 top-level fields: `id`, `archived_at`, `created_at`, `created_by`, `description`, `mcp_servers`, `metadata`, `model`, `multiagent`, `name`, `resource_arn`, `skills`, `system`, `tools`, `type`, `updated_at`, `version` and `execution_identity`.

The `type` field has the value `"agent"`. Your parser should allow for nulls, since `archived_at`, `multiagent` and `resource_arn` are all `null` in that example. `mcp_servers`, `skills` and `tools` are arrays, while `created_by`, `metadata`, `model` and `execution_identity` are objects.